Price Target and Recommendation is a level 2 heading in the Valuation Analysis pages of the draft report that Anthropic's initiating-coverage skill assembles in Task 5. Claude is told to extract the 'Price Target' text from Task 3's markdown valuation file and convert it to Word paragraphs. It should include the final recommendation (BUY/HOLD/SELL), the price target with % upside, key catalysts and key risks. The financial-services repository's README states that its outputs are draft work product for review by a qualified professional and are not investment advice.